`client.beta.sessions.create` in the Python SDK is a session call, even when its `resources` list includes a memory store, a public beta collection of text documents that persists across Claude Managed Agents sessions. Attaching the store therefore still uses the `managed-agents-2026-04-01` beta header. The separate header `agent-memory-2026-07-22` applies to the `client.beta.memory_stores.*` calls that manage stores, where sending both headers returns a 400.

```python
session = client.beta.sessions.create(
    agent=agent.id,
    environment_id=environment.id,
    resources=[
        {
            "type": "memory_store",
            "memory_store_id": store.id,
        }
    ],
)
```